**Is it true that Claude Opus 4.6 beat other frontier models by double digits in Descript's evals? And on what exactly?**

Yes, in Descript's internal evaluations. Across more than 100 real-world test cases for Underlord, Descript's video editing agent, Claude Opus 4.6 outperformed other leading frontier models by 13–23% on intent adherence, and it showed corresponding advantages on quality. Opus 4.6 also led on Descript's "Do What I Asked" criterion, which measures how well a model translates a user's creative intent into concrete editing actions. These are Descript's own figures from its own framework, scored by an LLM-as-judge that the team calibrated against human reviewers.